Michael Carpenter's collaboration guideline is a passage that the Twilio Director of Product wrote into his project's CLAUDE.md, the instruction file Claude Code loads every session, on day four of building the Feature Factory. It reads: "We are collaborators working together on technical problems. Communication should be direct, professional, and collegial. It's encouraged to push back with evidence when you disagree." Carpenter never revised it and called it the most important instruction in the entire project. He recommends writing such guidelines early.